SEP-2106, a Model Context Protocol (MCP) proposal created 2026-01-06 and now Final, chose not to simply extend `structuredContent` (a tool's structured output field) to allow arrays. It judged that step incomplete, since the root cause was schema types being artificially restricted to `type: "object"`. Allowing any valid JSON Schema instead enables the full power of JSON Schema 2020-12, aligns with the specification's claim of JSON Schema support, and offers a consistent approach in place of piecemeal fixes.